Stop reasons tell an application why a Claude API response ended, and with structured outputs they come first in the handling order: check, then parse. Structured outputs make Claude return JSON that follows a schema given in `output_config.format`, yet two events can end the response early, namely a refusal and the token limit. When the response is streamed, the stop reason is found in the `message_delta` event and should be checked before the output is used.